**Seeing how an organization's Slack defaults affect one workspace in Claude Tag**

The Claude Tag settings in effect in a Slack workspace reflect the organization's Slack defaults as well as the workspace's own values. Requesting `include_inherited=true` puts those applied values in `settings`. Without it, the field shows only what the workspace has stored, with null standing for a setting that is unset there and inherited. Either view is read through Get Slack Workspace in Anthropic's beta Organization API:

```
GET /v1/organizations/claude_tag/slack_workspaces/{id}
```